`addin.access` is an action in the Claude for Office add-in's `access_policies` setting, the JSON list of allow and deny statements. It is the kill switch: it decides whether the add-in runs at all on an open document. The decision is keyed off that document's Microsoft Purview sensitivity label or its path. Every other feature can be scoped to the open document too, in which case a `deny` turns that feature off while a matching document is open.